Fatima writes grants for a clean-water nonprofit. She has set Claude up with her style guidance and past proposals, and two colleagues want the same setup. She was about to email them the files and prompts, fearing that anything more would expose her own back-and-forth with Claude.

A shared project fits. In Claude, a project is a workspace with its own instructions, files and chats. On Team and Enterprise plans, sharing one passes along its instructions and files, not the chats in it, so Fatima's conversations remain private unless she shares them herself. Whether she can share depends on her organization: Owners decide whether projects can be shared or made public at all. Public here means visible to everyone in the organization, not to people outside it. If sharing isn't allowed, Fatima needs to ask an Owner.